**Q: Nothing in my request asks for thinking, so why is there a `thinking` block ahead of the text in some Claude Haiku 5.5 responses?**

Adaptive thinking is on by default on Claude Haiku 5.5. The model determines when and how much to think, so a response can start with one or more `thinking` blocks even when the request never mentions thinking. This is a behavior change from Claude Haiku 4.5.

The practical effect is that position no longer tells you where the answer is. Skipping exactly one block isn't reliable either, since there may be several `thinking` blocks or none. Select content blocks by their `type` field instead, and update any code that reads the first content block as the answer.